**Inspecting a Zoom App on Windows**

Inspecting a Zoom App while it runs in the Windows Zoom client starts with a right-click inside the app panel. If the menu offers "Inspect Element", choosing it opens DevTools for the client's embedded browser. The option may be missing: the Zoom plugin's Debugging Guide for the Zoom Apps SDK warns that client version and settings determine availability and that some surfaces do not support DevTools.